`client.Organization.RBACRoles` is the part of the Anthropic Go SDK (anthropic-sdk-go) that reads an organization's RBAC (role-based access control) roles. It has two methods. `Get` takes a role ID string, sends GET /v1/organizations/rbac_roles/{rbac_role_id} and returns `*anthropic.RBACRole`. `List` takes an `anthropic.OrganizationRBACRoleListParams` query, sends GET /v1/organizations/rbac_roles and returns `*pagination.PageCursor[anthropic.RBACRole]`.

```go
client.Organization.RBACRoles.Get(ctx context.Context, rbacRoleID string) (*anthropic.RBACRole, error)
client.Organization.RBACRoles.List(ctx context.Context, query anthropic.OrganizationRBACRoleListParams) (*pagination.PageCursor[anthropic.RBACRole], error)
```